**Preserved-thinking enforcement probe: request and outcomes**

The enforcement probe for preserved thinking reveals whether a request failing the Claude API's `thinking` block match gets an error. It goes to the model that the code targets and contains a history that model produced, edited so that a thinking block follows the edit. It carries the `thinking-binding-controls-2026-08-01` beta header and omits `prefix_mismatch_behavior`. The readings:

1. A 400 that the same request with unedited history does not get: the error was returned.
2. `thinking_mismatch_allowed` entries: no error was returned.
3. An empty array: nothing is proven.